**Worked example: a first review with no practice profile**

A lawyer has installed the ai-governance-legal plugin from Anthropic's anthropics/claude-for-legal repository but has not yet configured it. A vendor contract arrives, and she runs the vendor-ai-review skill, which accepts a vendor name or an attached contract:

```
/ai-governance-legal:vendor-ai-review openai-enterprise-agreement.pdf
```

Attaching the terms, or asking "is this AI contract okay", would also match the skill's description of when it should be used.

Her practice profile, the CLAUDE.md file meant to hold her team's positions, still contains `[PLACEHOLDER]`. For that case the skill tells Claude to offer two choices. She can run `/ai-governance-legal:cold-start-interview`, described as taking 2 minutes, to configure the profile and then get a review tailored to her positions. Or she can say "provisional" and get a review against generic defaults.

She wants to see the skill's work before committing, so she answers "provisional". The skill now has Claude run the review normally under four assumptions: US jurisdiction, middle risk appetite, lawyer role and no playbook. Because there are no configured positions to match, common vendor-AI risks are flagged from first principles.

The result has the skill's usual parts. It gives a bottom line, a review of each term, recommended redlines, and routing for what to do if the vendor won't move. The reviewer note and every finding block carry the tag `[PROVISIONAL]`. A closing message says the run used default assumptions and recommends `/ai-governance-legal:cold-start-interview` for output calibrated to her vendor governance positions, jurisdiction and risk appetite.